Creative Expression, often shortened to Expression, is one of the three dimensions of the Creative Value Lens, an analytical tool in Claude Academy's AI Fluency for Creative Work course. It is defined as the experience that the work produces. The other two dimensions measure different things: Human Connection is about the relationship a work facilitates, and Distinctiveness is about what makes it unlike any other work.